A call that looks unanswered after a reconnect might be one that your code already began, such as a deploy, and it shouldn't be launched a second time. In Claude Managed Agents sessions with async tools, a beta feature, the client returns that call's result once it's available, or reports an error stating that the outcome is unknown if the work is gone. Telling these calls apart from new ones relies on the client's own record of the calls that it started.